Devon runs agent sessions on his logistics company's own machines and wants to understand how a worker signals that it is still responsible for a job it picked up. On the Claude API, that signal is the Record Heartbeat endpoint. It records a heartbeat for a work item in a self-hosted sandbox environment, and the purpose of the heartbeat is to maintain the lease on that work item.

The route is:

```
POST /v1/environments/{environment_id}/work/{work_id}/heartbeat
```

Both path parameters, `environment_id` and `work_id`, are strings. Example requests send the beta header `anthropic-beta: managed-agents-2026-04-01`. Devon does not have to write this call himself, because the pre-built environment worker in the SDKs and CLI makes it automatically while it orchestrates sessions with self-hosted sandbox environments.